A pool-maintenance scheduling app moves its customer table to a new database, and a faulty import shifts one column down a row. Service summaries keep generating normally. A week later, one pool company asks why it paid for a competitor's Claude usage.

The app uses Linked billing, a beta part of Claude Platform OAuth that charges Claude API requests to a customer's own Claude organization. On a customer-billed request, the `anthropic-user-profile-id` header names a user profile, the app's record for one customer. When that header carries a different linked customer's profile, Anthropic bills that other customer's organization. The request goes through, and no error reports the mix-up.

The safeguard has to live in the app's back end. On each request, it should confirm that the profile ID it is about to send belongs to the customer whose work the request does.